Omar, a procurement specialist, finished moving Claude Desktop from his company's cloud provider to Claude Enterprise at his desk. That evening he opens claude.ai in a browser and can't find last month's sessions.

Migrated sessions stay on the computer and don't sync to claude.ai, so Omar finds them in Claude Desktop on the machine where he migrated. If he continues one of those sessions, its content is sent to Anthropic.

Other items do go to his Claude account:

* Uploaded skills
* Added instructions
* Added memory
* Plugin marketplaces
* The tool on/off switches of local MCP servers other than desktop extensions

Claude also sends standard usage data. An administrator explaining the move to staff can use this split to describe what remains local and what reaches the account.